*FTC v. Humor Rainbow/OkCupid* (March 2026) is the case cited in the US federal entries of the AI Governance Currency Watch, a reference file in Anthropic's AI Governance plugin (anthropics/claude-for-legal). According to the file, last verified on 2026-05-10, the case treated undisclosed training-data sharing as a §5 violation. The file presents it as an example of the FTC's §5 theory expanding.